**In what order should I debug a reconciliation mismatch?**

*My per-project sum is short of the total, and I've been guessing at causes.*

For the Usage and Cost Analytics API's beta reports by project or project tag (beta header `analytics-usage-cost-2026-08-24`), take the total from the same request with its group-by values left out. A difference in the last few decimal places is rounding. For a larger one, go in this order:

1. Confirm that your sum includes the rows with no project or no tag value.
2. Compare `data_refreshed_at` on the report and on the total. If the timestamps differ, send both requests again.
3. If they match, confirm that you read every page.
4. If you did, send both again, because results can change between pages.